When does the hosting choice on Microsoft Foundry matter for a Claude reasoning budget? With Claude Haiku 4.5 it does not, because extended thinking (`thinking.type: "enabled"` with `budget_tokens` on the Messages API) is available for that model whether Azure or Anthropic hosts it. With any other listed model it decides the outcome. Claude Sonnet 4.6 and Claude Opus 4.6, both deprecated for the feature, and Claude Opus 4.5, which is available, show up only under the hosted-on-Anthropic option.